The "Common Gotchas" table in the Zoom plugin's rate-limits reference (Anthropic's knowledge-work-plugins repository) explains several surprising Zoom API results. A 429 (Too Many Requests) on the first request of the day means another app on the account used the quota. Limits that differ from the documented ones call for checking the account type: Free, Pro or Business+. A daily limit hit unexpectedly comes from Heavy and Resource-Intensive APIs sharing a quota.